Sofia scripts the setup of her workstations and dislikes clicking through settings panels. She committed a preference about instruction files to her project's settings file, and nothing changed.

Claude Code lets her set **Project instructions**, the choice of which instruction files load, in a settings file instead of through `/config`, but only in certain files. It reads the entry from `~/.claude/settings.json`, a `--settings` file, or managed settings, and ignores it in project and local settings files. The entry goes in `pluginConfigs` under the ID of the built-in plugin that reads `AGENTS.md`. This one has Claude read both `CLAUDE.md` and `AGENTS.md`:

```json
{
  "pluginConfigs": {
    "cc-plugin-agents-md@builtin": {
      "options": { "instructionFiles": "claude-md-and-agents-md" }
    }
  }
}
```

Sofia moves it to `~/.claude/settings.json`. Versions before v2.1.285 ignored this ID and used `agents-md@builtin`.